Told to trim advertising costs without losing bookings, the manager of a small hotel group needs to find the money that brings no guests, and she would like a suggestion for what to do about each item.

In Claude, the Adspirer Marketing Analytics plugin has a command for that review:

```
/wasted-spend
```

Adspirer's listing describes it as a read-only review of ad spend that is not converting, meaning spend that does not lead to the action she wants, such as a booking. It looks across her connected ad platforms at things such as search terms, keywords, placements and audiences. For each item it proposes a fix. The fixes are proposals only: the plugin never changes the user's accounts, according to Adspirer, so she decides which to apply and applies them herself.